**Spotting new kinds of work and self-built automation**

*I lead enablement at our company, and we're on Claude Enterprise. I already know people draft emails and such. What I'm curious about is whether Claude is letting us do things we never did before, and whether folks have automated their own chores. Can a smart report tell me that?*

Yes, a smart report has a dedicated section for each question. "New to the organization" shows work that was new to your organization. "Automating their own work" shows the work that people have automated for themselves. Both appear in each smart report, the Claude Enterprise feature that analyzes a sample of a team's transcripts. The feature is off by default, so it has to be turned on in your organization's settings before anyone can run one.